Google Docs, as listed among the Claude marketplace plugins, covers review work as well as direct editing. With Google Docs connected, Claude can leave comments on a document. It can also respond to suggestions that appear in that document. Commenting is prominent enough to appear in the listing's tagline, "Edit, comment on, and summarize your documents."